# Organization marketplaces in the Compliance API activity feed

Claude's Compliance API lists an organization's activities at `GET /v1/compliance/activities`. Every activity type has its own set of fields, and several types describe the life of an organization marketplace, which holds plugins for the organization.

The history begins with `marketplace_created`, written when an admin creates an organization marketplace. Its `marketplace_id` field holds the tagged ID of the marketplace. Two further fields are optional: an `attestations` array and `default_installation_preference`.

That second field records the default installation preference the marketplace started with. It takes one of four values: `required`, `auto_install`, `available` or `not_available`. The default reaches only those plugins in the marketplace that have no preference of their own. If the admin set no default at creation, the field is absent from the activity.

Control over a marketplace can be extended to a custom role in the organization's role-based access control (RBAC). When an admin allows such a role to manage an organization plugin marketplace, the feed records `marketplace_manager_role_assigned`. The reverse step, in which an admin stops the role from managing it, appears as `marketplace_manager_role_unassigned`. Each of the two activities names both parties, the marketplace in `marketplace_id` and the role in `role_id`.

The history ends with `marketplace_deleted`, which shows that an admin deleted the organization marketplace. It carries `marketplace_id`, so a reader can match the deletion to the creation activity and to the role changes that came between them.